**Design note: where a conversation lives when we use message threads**

Our research agent runs on `claude-sonnet-5-6` through the Claude Messages API, using message threads (beta header `message-threads-2026-08-12`). The first request uploads the conversation, system prompt and tools. Later requests carry new messages and the prior response `id`, and the API reconstructs the rest before invoking the model. Up to three copies of the conversation can exist, each with its own lifetime.

**The server's copy.** This one is temporary and best-effort. The API chooses a retention time with each response that it stores, and we have no control over the value. Our planning figure is 5 minutes after the most recent stored response. The real figure may be shorter. It may also be longer, up to 1 hour, and a long time on one response promises nothing about the next. The contents stay in memory under encryption with a server-managed key, are never written to durable storage, and are deleted within 1 hour of the thread's last use. The feature is not eligible for zero data retention (ZDR), and using it leaves other ZDR-eligible features unaffected.

**The SDK helper's copy.** The thread helper, created in Python with `client.beta.messages.thread(...)`, builds requests for us and holds the complete conversation in our process memory. That copy lasts while the helper object exists. The helper saves it to no other place.

**Our copy.** Research sessions continue across deployments, which end the process. Neither of the first two copies is dependable across that boundary, so the agent writes every message to our own store.